Default settings for everyone else are one layer of Claude Code managed settings, alongside per-group settings, the group order, and the choice between organization-wide and by-group application. Clearing, setting, or replacing those defaults takes `write:claude_code_managed_settings`, which also changes the mode and order and creates, replaces, or deletes a group's settings. Viewing any layer takes `read:claude_code_managed_settings`. The Claude Code Managed Settings API is in beta, and an Enterprise Admin API key with these scopes cannot act outside the organization it was created in.